A valuation consultant once abandoned a half-built peer model after finding that it mixed dissimilar companies and switched between millions and billions. He wants a checklist for the start of the next one. The comps-analysis skill, in the market-researcher plugin of Anthropic's financial-services GitHub repository, has Claude take four steps before building a comparable company analysis:

1. Define the peer group. The companies must be truly comparable, with similar business model, scale and geography.
2. Choose the right period. LTM (last twelve months) smooths seasonality, while quarterly figures show trends.
3. Standardize units upfront, since the skill says the millions vs. billions decision "affects everything".
4. Map data sources, so that the origin of each number is known.

The first and third steps address the consultant's two earlier problems directly, and all four come before any raw data is entered or formulas are written.